The owner of a commercial cleaning company has a list of office managers he has never met. How many times should he write to them, how far apart, and how long should each note be?

For strangers like these, the outreach-composer skill in Anthropic's Small Business plugin uses a cold outreach sequence of 4 messages over 3 weeks. Each message has a day, an angle and a ceiling, meaning a maximum word count:

| # | Day | Angle | Ceiling |
|---|---|---|---|
| 1 | 0 | The trigger: why them, why now, one small ask | 120 words |
| 2 | +4 | A comparable result from a similar customer, with a specific number | 60 words |
| 3 | +11 | Something useful that asks nothing | 80 words |
| 4 | +21 | A clean close-out that says he will stop and leaves the door open | 40 words |

The angles differ because the skill requires every message to add something new.